**With new AI models and vendors appearing all the time, how does GitLab decide which to use?**

GitLab created a model evaluation team for that job. According to Anthropic's customer story on the company, the team assesses both new vendors and new versions of models, with the aim of ensuring that GitLab uses the best tool for each task. The team is part of GitLab's multi-model approach, in which the company chooses the right model for each use case. Those use cases include generative coding, interactive chat, planning summarization, and explaining and remediating software vulnerabilities.